**How many MCP authorization extensions are available**

The ext-auth repository offers two official ways to extend authorization in the Model Context Protocol (MCP). For software that must authenticate with no user involved, the extension is named OAuth Client Credentials. For organizations whose employees should reach MCP servers through the company's identity provider, the extension is named Enterprise-Managed Authorization. An MCP client has to support either one explicitly before it can be used.